Allowing just `sts:AssumeRole` and `sts:SetSourceIdentity` in an AWS organization policy exception should be sufficient for an Enterprise Frontier Safeguards (EFS, in beta) customer-owned bucket on Amazon S3. That is an expectation and not an observed result. The account-wide exception is the only one under which Anthropic has seen a pass from the Claude Console's setup check, **Test setup**.